Listing, describing, querying and downloading datasets from Claude maps to four tools called `list_datasets`, `describe_dataset`, `query_datasets` and `download_dataset`. The same tool list also contains `describe_onfire_schema`, `get_tenant_settings`, `get_current_tenant`, `ask_onfire`, `load_onfire_guide` and `resolve_insights`. These ten tools come with the Onfire connector on the Claude marketplace, which connects Claude to Onfire's AI revenue-intelligence platform.